**Worked example: scopes for a Zoom Events session manager**

A developer is building a tool that prepares sessions in Zoom Events and needs the OAuth scope for each endpoint it will call. The scopes here come from the Sessions table of the granular scopes reference in the partner-built Zoom plugin for Claude, kept in Anthropic's knowledge-work-plugins GitHub repository.

The first feature handles session reservations. The tool lists them with `zoom_events:read:list_session_reservations`, adds them with `zoom_events:write:session_reservations` and deletes them with `zoom_events:delete:session_reservations`.

Polls and interpreters come next. Existing ones are listed with `zoom_events:read:list_session_polls` and `zoom_events:read:list_session_interpreters`. The endpoints that change them are named "Create or update session polls" and "Create or update session interpreters", and both take update scopes: `zoom_events:update:session_poll` and `zoom_events:update:session_interpreter`.

A third feature shows and edits the session's livestream configuration, which is read with `zoom_events:read:session_livestream_config` and updated with `zoom_events:update:session_livestream_config`.

Finally, the tool calls the endpoint that gets a ticket session join token by Event ID and Session ID, which uses `zoom_events:read:session_token`.

The complete list of base scopes has ten entries:

```
zoom_events:read:list_session_reservations
zoom_events:write:session_reservations
zoom_events:delete:session_reservations
zoom_events:read:list_session_polls
zoom_events:update:session_poll
zoom_events:read:list_session_interpreters
zoom_events:update:session_interpreter
zoom_events:read:session_livestream_config
zoom_events:update:session_livestream_config
zoom_events:read:session_token
```

All ten are also listed with an `:admin` suffix, so the join token endpoint, for example, appears with `zoom_events:read:session_token:admin` as well.